Some pulmonary notes report a lung function figure twice, once before a bronchodilator and once after. A respiratory therapist gathering results for a quality project needs a way to say which figure counts.

In the clinical-note-extract skill from Anthropic's anthropics/healthcare GitHub repository, that instruction belongs in `desc`. It is the one required key in every entry of the extraction schema: a single line stating what counts as the variable, in the note's own terms. It matters because the worker, the subagent that reads a note and extracts the values, reads this line. The skill's own example settles the therapist's question inside the description:

```json
"fev1_pct": { "desc": "FEV1 as percent of predicted, post-bronchodilator if both reported",
              "check": {"kind": "range", "min": 5, "max": 150, "unit": "%"} }
```

The other two keys, `finding` and `check`, may be left off, but no entry goes without `desc`.